Three complaints reached Omar about his remote choir rehearsal page: some singers hear nothing on arrival, some sing without noticing they are muted, and many want a meter that shows their microphone is picking up sound.

The Zoom Video SDK for Web has an event for each. `auto-play-audio-failed` fires when the browser blocks audio autoplay, and `speaking-while-muted` fires when speaking while muted is detected. Neither carries a payload. `current-audio-level-change` fires when the local audio level changes and delivers a numeric `level`.

```typescript
client.on('auto-play-audio-failed', () => {});

client.on('speaking-while-muted', () => {});

client.on('current-audio-level-change', (payload: {
  level: number;
}) => {});
```

Omar tells singers their browser blocked sound on the first event, shows a "you are muted" reminder on the second, and drives the meter from `level` on the third.